**The inbox directory of the Claude Code Telegram plugin**

`~/.claude/channels/telegram/inbox/` is where Anthropic's Telegram plugin for Claude Code saves photos sent to the bot. The local path of each downloaded photo is included in the `<channel>` notification, so the assistant can open it with `Read`. Telegram compresses photos, so a user who needs the original file should send it as a document instead, by long-pressing and choosing Send as File.